**Two customers, one assistant, separate notes**

A Java or TypeScript service in which many customers talk to the same Claude-based assistant has to stop one customer's saved notes from reaching another. That protection is written in the service's tool handlers, as per-user memory directories plus authentication, because the reference implementations have no access control built in. For the storage work itself, the Java and TypeScript SDKs provide helper classes or functions, as do the Python and C# SDKs. What they help implement is the backend of the Claude API memory tool.